Anthropic's guide "Building Effective AI Agents" begins its executive summary with a two-part contrast: "Generative AI answers questions. AI agents solve problems." From there the guide argues that agents give companies across industries the potential to scale operations in ways current automation could never deliver. It names three such kinds of work: open-ended problem-solving, dynamic decision-making, and complex multistep processes where the path forward isn't predetermined.